Moderators of a gardening forum can ask Claude to condense a long thread, and the TypeScript service behind that button should record the thread's size first. Its author had seen a Python example using `count_tokens` and was unsure what the equivalent was called in his language.

In the Anthropic TypeScript SDK the method is `client.messages.countTokens`, in camel case. It accepts an object with `model` and `messages` and is awaited. The count arrives in the result's `.input_tokens` field, which keeps its underscore.

```typescript
const model = "claude-opus-5-6";
const messages = [{ role: "user", content: threadText }];

const counted = await client.messages.countTokens({ model, messages });
console.log(counted.input_tokens);
```

This reaches the Claude API endpoint `POST /v1/messages/count_tokens`, which returns accurate counts for Claude models. Those counts differ by model, so the `model` value should match the one that writes the thread summary.